**Displaying the refreshed dashboard, or reporting a failure**

After an expense is saved in the anthropics/claude-agent-sdk-demos email agent, the updated dashboard is displayed because the action's result lists a component to render, along with `success: true` and a message. A failure takes another path: the catch block writes the error with `context.log` and the result carries `success: false` and a message beginning `Failed to add expense:`. This behavior belongs to the specified TypeScript example action `add_expense`, where `stateId` is `'financial_dashboard'` and the success result includes:

```typescript
components: [{
  instanceId: `comp_${Date.now()}`,
  componentId: 'spending_chart',
  stateId
}]
```